# Troubleshooting: Exceptions While Building or Sending a Messages Request in the Anthropic Java SDK

A Messages call in the Anthropic Java SDK has two stages. First a builder produces a `MessageCreateParams`. Then `client.messages().create(...)` takes that object and returns the API's response, deserialized as a `Message`. `createStreaming()` is the streaming counterpart of `create()`. Identifying the stage that fails narrows the cause.

## `build()` throws `IllegalStateException`

A required body parameter or property was never set. Set it. If the omission is deliberate, pass `JsonMissing.of()` to that parameter's builder method:

```java
import com.anthropic.core.JsonMissing;
import com.anthropic.models.messages.MessageCreateParams;
import com.anthropic.models.messages.Model;

MessageCreateParams params = MessageCreateParams.builder()
    .maxTokens(1024L)
    .model(Model.CLAUDE_OPUS_5_6)
    .messages(JsonMissing.of())
    .build();
```

## `create()` gets an API error after `messages` was omitted

This is the expected outcome for the code above. `JsonMissing` gets the request past the builder's check, but the Claude API still answers it with an error.

## `create()` or `createStreaming()` throws after a forced omission

Only some required parameters can be dropped. Omitting `model` or `maxTokens` causes an exception in both methods. Omitting `messages` causes one in `createStreaming()` as well, so the request shown above cannot be streamed. Restore the parameter.

## `create()` or `createStreaming()` throws `AnthropicInvalidDataException`

Look for a `JsonValue`, the SDK's class for a JSON value, carrying an undocumented or unsupported value in `model`, `maxTokens` or a non-null `thinking`. Builder methods for documented body parameters generally accept such values, but these three are exceptions on a Messages request, because the SDK reads them itself ahead of sending. Supply normal values, such as `1024L` for `maxTokens`. For a model that lacks a constant, call `of()` on the `Model` class.